**Anthropic's Go tool-loop example ranges over `resp.Content` in two places. Isn't one pass enough?**

The two passes run under different conditions. In the Claude Go SDK's example manual loop, the first runs on every response and prints text. The second runs only once the stop reason is confirmed as `tool_use`, and it handles tool calls:

```go
for _, block := range resp.Content {
    if text, ok := block.AsAny().(anthropic.TextBlock); ok {
        fmt.Println(text.Text)
    }
}
// pause_turn: continue; anything other than tool_use: break
for _, block := range resp.Content {
    // handle anthropic.ToolUseBlock
}
```

A merged pass below the checks would skip text from paused responses and from the final answer. A merged pass above them would run `anthropic.ToolUseBlock` calls before the stop reason shows they are complete.